**I installed the pdf-viewer plugin from anthropics/knowledge-work-plugins. I assume that if I ask for a summary of a paper, Claude is supposed to open it in the viewer first?**

No. The plugin's view-pdf skill directs Claude to the native Read tool for pure ingestion, which covers requests like "Summarize this PDF", "What does page 5 say?" and "Extract the table from section 3". The viewer is reserved for cases where the user wants interactivity: opening a contract, highlighting key terms for review, filling out a form, signing a page, or stamping a document CONFIDENTIAL. The skill gives its reason plainly: the viewer's value is showing the user the document and collaborating on markup, not streaming text back to Claude.